**Adding the PagerDuty plugin in Claude Tag**

The PagerDuty plugin, which lets Claude know how to call the PagerDuty API, can be added to Claude Tag in one of two ways. If the PagerDuty connect form offers to include the plugin, the admin leaves that box selected. If the form makes no such offer, the admin adds the plugin separately on the **Skills and plugins** tab of the Claude Tag settings.